Holding an excluded role isn't enough to be left out of Claude Enterprise Inference hooks, which route requests to an AI security server for verdicts. The member must also be set to **Custom roles**, and the role has to be one your organization created, since built-in roles can't be chosen. For a member who qualifies, interactive sessions go uninspected. If the beta **Check files** setting is on, that person's uploads also bypass the file check and the organization's size limit. This mechanism is the role exclusion under **Who is inspected**.